While reviewing a new integration, a business intelligence developer wants the exact names of the operations Claude can call when someone explores data or asks a question, leaving charts and dashboards aside for now.

The Claude marketplace listing for Sisense MCP, the connector between Claude and Sisense analytics, names its tools. Six of them fall outside the widget, chart and dashboard groups:

```
getDataSources
getDataSourceFields
getDataPreview
buildQuery
loadSkill
listPulses
```

Alongside these names, the connector's stated abilities include discovering the data sources an account can access, inspecting a model's tables, fields and joins, asking a business question that Sisense turns into a query and runs, and checking Pulses to see what fired and why. Every request runs as the signed-in Sisense user, with existing permissions unchanged.